**Would a fixed sleep before `archive()` fix my occasional "while running" 400s, or is there something better?**

Poll the status instead. A Claude Managed Agents session's queryable status lags slightly behind the `session.status_idle` stream event, so confirm it before you archive or delete. This TypeScript example (beta namespace) tries up to 10 times, 200 ms apart:

```ts
let s
for (let i = 0; i < 10; i++) {
  s = await client.beta.sessions.retrieve(session.id)
  if (s.status !== 'running') break
  await new Promise(r => setTimeout(r, 200))
}
if (s?.status !== 'running') {
  await client.beta.sessions.archive(session.id)
}
```

If the session is still running after about 2 seconds, skip the archive and let it settle or escalate. The status check alone isn't sufficient while a workflow run is open on the session.